**When a declined Claude API request is retried, and when it is not**

A refused request can end in one of two ways under Anthropic's recommended fallback handling. If Anthropic recommends a fallback model for the category of the refusal, the Claude API retries the request on that model. If the category has no recommendation, no such retry happens and the refusal stands. Developers get this behavior, announced as a beta on July 24, 2026, by sending the `server-side-fallback-2026-07-01` header and giving the `fallbacks` parameter the value `"default"`.